**`notifications/tasks` and polling in the MCP Tasks Extension**

`notifications/tasks`, the status notification that a server may push in the Model Context Protocol (MCP) Tasks Extension (SEP-2663, created 2026-04-27), includes the full task object. A client that has subscribed to task status notifications can therefore read the complete task state and the final results without polling the `tasks/get` method. Clients MAY continue to poll `tasks/get` in addition to subscribing, but they need not do so.